Dropping fields or rewriting tool-use IDs in responses and streaming events goes against what Claude Code expects of an LLM gateway. As long as the upstream accepts the format that the gateway receives, the gateway should relay requests and responses without altering them. For auto mode in particular, the outcome of the server-side checks gets back to the session only if the gateway preserves the field called `safeguard_results`.